Background commands received two improvements in Claude Code 2.1.349. The first applies to cloud, `-p` and Agent SDK sessions: when a background command reaches its two-hour limit, Claude can keep waiting for a long job, or resume it. The second concerns background commands that are stopped because memory runs low, which Claude can now restart in order to keep waiting for something or to resume a job.